An email about a failed bucket check reached the team behind a genealogy-research assistant. When a developer opened the Claude Console, the bucket's label looked the same as the week before, and he wondered whether the message was a mistake.

Both can be right. The bucket is customer-owned storage for Enterprise Frontier Safeguards (EFS, beta), and it shows **Draining**: no workspace uses it now, but one did. Anthropic's daily check still covers such buckets, yet a **Draining** bucket keeps that label after a failure and never moves to **Failed last check**. Anthropic usually still emails about the failed check.

For an Amazon S3 bucket, the Admin API gives more detail. When `status.type` is `draining`, `status` includes `healthy`, which says whether the latest check passed, and `last_checked_at`, which says when it ran. The organization must keep the bucket, and Anthropic's access to it, while it drains.